**Claude Code Q&A: when hooks were released**

*I'm new here and keep seeing people talk about "hooks" in Claude Code. When did those first appear, and where can I read up on them?*

Hooks were released in Claude Code 1.0.38. The release note gave "special thanks to community input" in a GitHub discussion, issue #712 of the anthropics/claude-code repository, found at https://github.com/anthropics/claude-code/issues/712. For learning how the feature works, the documentation lives at https://code.claude.com/docs/en/hooks. Later releases built on that first version: 1.0.41, for example, split Stop hook triggering into Stop and SubagentStop, and 1.0.48 added a PreCompact hook.